Aisha, a release engineer, has a workaround in mind. Her Linux host stops Claude Code an hour after Claude Desktop disconnects, so she plans to schedule a recurring `/loop` task in her SSH remote session, hoping regular activity will keep the engine alive overnight while her laptop sleeps.

This won't work. An idle Claude Code engine on the host can start a turn by itself, for example when a `/loop` task comes due, but such a turn doesn't pause or restart the count toward the host's unattended time limit. If the turn is still running at the limit, it ends with the engine.

The count depends on the connection: it doesn't run while Claude Desktop is connected, and a reconnection starts it over. For overnight work, Aisha can keep the device awake and connected. This limit is set on Linux hosts and requires Claude Desktop 6.6395.0 or later.